Players in an escape room tap a tablet for hints, and the venue's backend asks the Claude API to write each one. One Saturday several hint requests come back with HTTP 529, and the developer starts shortening her prompt, guessing that she asked for too much.

The prompt is not the cause. Status 529 has the error type `overloaded_error`, which means that the Claude API is temporarily overloaded. It is a retryable error, so the backend should send the same request again with no edits. A request over the size limits would get a different answer, 413 `request_too_large`, which is not retryable.

```python
if status == 529:   # overloaded_error: temporary, retryable
    retry_same_request()
```

Here `status` is the HTTP status code of the response, and `retry_same_request` is the venue's own helper function.